Sometimes an admin allows a hostname with a domain entry in a Claude Tag bundle and Claude in Slack still can't open a page there. In an Anthropic-hosted environment, the wording of the error identifies one cause. If it reads "blocked by the network egress proxy", the request came from the built-in fetch tool, which domain entries don't govern. The channel needs an environment, meaning the sandboxed compute configuration its sessions use, with a network access setting that permits that host.